**Q: The exchange with Anthropic gave me back an `expires_in` number. Is that a Unix timestamp? And did my Okta setup even work?**

It is a value in seconds, not a timestamp. In Workload Identity Federation (WIF), your workload trades a JSON Web Token (JWT) issued by Okta for a short-lived Claude API access token. The exchange succeeded if the response holds two things:

- `access_token`, a string that starts with `sk-ant-oat01-`
- `expires_in`, expressed in seconds

If you see both, your Okta federation is working. A failed exchange looks quite different: it can come back as an opaque `401` `authentication_error` with the message `Authentication failed`. In that case the deny reason is on the authentication history page in the Claude Console.